To aim the SDK or the `ant` CLI at a self-hosted Claude Managed Agents server, you export an address and a key. On Kubernetes, you also leave the port-forward up while you work. On a local setup at port 8400, the key is extracted from `.env` with `grep` and `cut`, so the shell must be in the directory containing `.env`:

```bash
export ANTHROPIC_BASE_URL=http://127.0.0.1:8400
export ANTHROPIC_API_KEY=$(grep '^CMA_SERVER__API_KEY=' .env | cut -d= -f2)
```

These exact values belong to the quickstart stack.